A manual tool use loop, in the Claude API Go SDK, is one where your code executes tools and sends results back itself. It fits three needs: a tool call that requires a person's approval first, custom logging, and conditional execution. Outside those needs, use the tool runner, `BetaToolRunner`, which is in beta and is recommended over the manual loop.